Once a Claude API response has started, the remaining tokens arrive at some rate until the last one is delivered. That rate covers only the window from first token to last, and it counts thinking tokens as part of what arrives. Stated in tokens per second, it is known as output speed, or OTPS, and it is one of four measures that locate where an application's wait comes from.